**Q: We're writing a device trial protocol with Anthropic's clinical-trial-protocol skill, and I couldn't find an SAE definition in the device rules. I take it we have to write our own?**

That's right. The NIH/FDA template in the anthropics/healthcare repository notes that the device regulations contain no definition of a serious adverse event (SAE), so investigators should develop an appropriate definition for their study. The example SAE text in Section 8.3.2 comes from the drug regulations, 21 CFR 312.32(a). Your definition could include an unanticipated adverse device effect, a term defined in 21 CFR 812.3(s), but the template cautions that an SAE is broader than that definition.